Rosa administers systems for an online ticket seller and wants to rehearse an outage with an agent at Anthropic's Agent SDK workshop. Her scenario has three ingredients: a list of what is running, a stream of warnings, and her team's written procedures for fixing things. She needs to know where each one goes.

The `ops` tool category in the workshop's freeform breakout lines up with that split, because it uses three data files:

- `services.json` lists services with their status, dependencies, current alerts and last deploy.
- `alerts.json` lists alerts with a `fired_at` value, service, severity and message.
- `runbooks.json` lists runbooks, each a procedure with an ID, title, summary and steps.

The directory `02-breakouts/freeform/data` starts out intentionally empty, so Rosa creates the three JSON files there and enables the `ops` category.